Sharing a Slack channel with another workspace affects the access that applies to Claude in that channel. For an auditor, matching attachments to channels and workspaces through the Claude Tag API (beta, restricted to Claude Enterprise organizations) may therefore not describe a shared channel accurately. What sharing changes is the set of applicable Claude Tag Bundles, each of which is a named collection of access such as connectors and repositories.